The frontend-design skill, a set of custom instructions for Claude that Anthropic showed in its November 19, 2025 article on creating Skills, includes guidance on motion. It tells Claude to prioritize CSS-only solutions for HTML and to use the Motion library for React when that library is available. It also asks for scroll-triggering and hover states that surprise. The skill holds that one well-orchestrated page load with staggered reveals, using `animation-delay`, creates more delight than scattered micro-interactions.